A brand manager at a hotel group keeps a hand-edited spreadsheet of the Claude Design templates that staff can browse. It goes stale whenever a designer releases a new one or withdraws an old one without telling her.

A developer on her team can replace the manual tracking with the Claude Compliance API. Its activity feed, at `GET /v1/compliance/activities`, has one type for each direction. `design_project_published` means a Claude Design template or design system was published and became discoverable by everyone in its organization. `design_project_unpublished` means a template or design system was unpublished, which removes it from the organization's shared gallery.

```http
GET /v1/compliance/activities?activity_types[]=design_project_published&activity_types[]=design_project_unpublished
```

The results are paginated. A page may hold fewer than `limit` activities while `has_more` is still `true`, so the script should continue paging until `has_more` is `false`.